At a publishing house, editors install plugins for style checks and reference lookups, and several of those plugins connect to remote services that the IT lead, Abena, has never heard of. She has been keeping a spreadsheet of addresses and asking people to uninstall the offenders. Claude Desktop on third-party (3P) has a key for this job: `allowedPluginMcpServers`.

A plugin can bundle MCP servers, and remote bundled servers remain allowed even with `isLocalDevMcpEnabled` set to `false`, whether the plugin came from the organization's marketplaces or from a user. Abena sets `allowedPluginMcpServers` to a list of URL patterns, which limits plugin-bundled servers to the ones that she names. If she wants none, she sets it to an empty list, which admits no plugin-bundled server.